# Troubleshooting: the follow-up session repeats research that was already saved to memory

**Applies to:** agents on the Claude API that use the client-side memory tool, `memory_20250818`, with a Python file backend like the `MemoryToolHandler` class in the Claude Cookbook's context engineering notebook.

**Symptom.** A second session searches again and re-reads documents that an earlier session had already summarized into `/memories`.

**What an empty memory looks like.** The notebook's baseline run shows the pattern. Given an empty directory, the follow-up session went back to searching and read all eight review documents, four of which Session 1 had read before. It took 9 turns and peaked at 333,977 tokens of context.

**Check 1: was memory consulted?** Look at turn 1. In Session 1 and in the empty-memory run alike, the opening action was `view /memories`, in line with the tool's auto-injected protocol of viewing the directory first. That call alone does not prove that any notes were there.

**Check 2: were notes written?** Storage lives in your application, so you can read the backend directory without going through Claude. Here `memory` is the first session's handler:

```python
for f in sorted(memory.base.iterdir()):
    content = f.read_text()
    print(f.name)
```

**Check 3: did both sessions share a backend?** With no `base_dir` argument, the handler's constructor makes a new temporary directory:

```python
def __init__(self, base_dir: str | None = None):
    self.base = Path(base_dir or tempfile.mkdtemp(prefix="memory_"))
    self.base.mkdir(parents=True, exist_ok=True)
```

The notebook relies on this for its baseline, `empty_memory = MemoryToolHandler()`. If your follow-up builds its own handler the same way, it starts with nothing.

**Fix.** Pass the earlier session's handler, meaning the same storage backend, to the follow-up session.